Compaction, a beta feature, has the model write a summary of a conversation. In Anthropic's testing of compaction, Claude Opus 5.6 wrote longer summaries than Claude Opus 5.5. The `max_tokens` limit affected whether a summary arrived at all: at a value of 4,096, Claude Opus 5.6 often returned no summary for a long conversation.